**Worked example: two seats together with SlickTrip**

Consider a couple who want to sit side by side on a particular flight and who use the SlickTrip travel plugin in Claude.

Their first step is to connect the plugin. SlickTrip asks for a free account, and they can sign in with Google, Apple or email. From then on, their searches, alerts and saved lists all run inside Claude.

They check the flight and find no two adjacent seats open. SlickTrip lets them set an alert on a row with two seats together, and the plugin then does the checking by itself. If a seat opens, SlickTrip emails or texts them. The same notification arrives if they also track the fare and its price falls.

Suppose the couple also have a route in mind for some later trip but no fixed dates. For that they can create a bucket list, an alert for a route or a place with flexible dates and a price they are willing to pay. A hotel stay can be tracked as well.

The plugin's flight and seat tools include `search_flights`, `search_return_flights`, `flight_lookup`, `route_airlines`, `price_calendar`, `seat_availability`, `track_seats`, `track_flight`, `add_flight_bucket_list` and `booking_options`.